# The cwc-makers plugin: an overview

Anthropic keeps its own plugins in the `claude-plugins-official` marketplace for Claude Code, and cwc-makers is one of them. Its job is onboarding for a piece of hardware: the Code-with-Claude Makers Cardputer kit, described at claude.com/cwc-makers. The kit is built around the M5Stack Cardputer-Adv.

Onboarding here means getting firmware and a first set of apps onto the device. Claude carries out the software side of that work. The person holding the device has a single physical task, which is to press the download-mode button on the back of the Cardputer-Adv, and Claude guides them through that press as part of the process.

The plugin stays useful once setup is done. A user can describe the next thing they want on the Cardputer, and the plugin's README offers a magic 8-ball, a pixel pet and a weather ticker as examples. Claude writes the app in MicroPython and pushes the code to the device. Flashing the firmware again is not needed for these later apps.

The plugin's skill content did not originate in the plugin itself. It is vendored, meaning copied in, from the `moremas/build-with-claude` repository. Both projects carry the same license: cwc-makers is released under Apache-2.0, and so is `moremas/build-with-claude`.